**What the model and the user see about available skills**

A model needs to know what a skill is for and what to pass to load it. The `name` and `description` answer the first question; the host's label for the originating server together with the `SKILL.md` URI answers the second. Users need something different: a way to inspect skills, switch each on or off, and see its provenance. One merged list of filesystem and Model Context Protocol (MCP) skills serves both, with enabled entries going into the model's context, in the illustrative host design of SEP-2640, the MCP Skills Extension created 2026-04-23.